Storing and querying embeddings for a Claude retrieval agent requires an authenticated connection to the vector database. In "Claude RAG agents with LangChain v1", the March 14, 2024 Claude Cookbook tutorial, that database is Pinecone, and the installed Python package is `pinecone-client` at version 3.1.0, although the import name is `pinecone`. Passing the free Pinecone API key to the `Pinecone` constructor yields the client, `pc`:

```python
PINECONE_API_KEY = "<YOUR_PINECONE_API_KEY>"

from pinecone import Pinecone
pc = Pinecone(api_key=PINECONE_API_KEY)
```